A platform team lead has finished setting up Claude in her incident channel and wonders whether she must also turn on a recurring status summary. She is watching token spend and does not want anything running that the team did not choose.

In the On-Call Kit (GitHub repository anthropics/oncall-kit), that recurring summary is the weather report, routine 6 in `templates/routines.md`, and it is opt-in. A routine is standing work that a human pastes into the channel, so the weather report runs only if someone pastes it. Its heading says to read the cost paragraph first. That paragraph, "What this costs (read once)", gives rough, model- and stack-dependent anchors of about 2–5k tokens per full weather cycle and about 0.3k per early exit, and tells teams to measure during their pilot. She can read it, then decide whether to add the routine.